A worktree refusal in Claude Code, the error beginning `Refusing to use <path> as an isolation worktree`, does not remove the directory. Claude Code leaves the refused directory where it is because it may hold work. If the recovery for your message is to recreate the worktree (the separate git checkout for a session or subagent), first salvage any changes you need from the old directory, which remains on disk.